**I'm a sociology grad student and most research tools I try feel built for biologists. Would the Consensus connector for Claude be any use for my kind of question?**

Yes, social science is one of the areas it covers. The Claude marketplace listing for Consensus says the connector can be used to find studies on scientific, medical, health, and social-science questions. A sociology question therefore falls within its stated scope, alongside questions about medicine, health, and science more broadly. You put the question to Claude in plain language, and Consensus searches academic papers from Semantic Scholar, OpenAlex, and PubMed and returns the studies it finds most relevant. Results can also be narrowed by field of study.